Sofia runs a bike shop's website and is adding two abilities to her coding assistant: one looks up product photos and one deletes old listings. She wants the difference between them declared, and she wants the lookup to hand back pictures.

In Claude Code, a mod (plugin code that extends the tool) registers tools with `$.tool.register`. Version 2.1.333 added traits for such tools: read-only, concurrency-safe, destructive, runs code, a search hint, a when-to-use line and a display title. Sofia marks the lookup read-only and the deletion destructive.

The release also added two fields to a mod's `tool.run` answer. `content` gives Claude text and image blocks for a tool call, which carries her photos. `isEnd` ends the turn after the call.